# How to fetch a full day of Claude Code usage records

To collect every record for one day from the Claude API's beta Claude Code Usage Report endpoint, request the first page and then follow the cursor until none remains.

**1. Request the day.** Send `starting_at` as a UTC date in YYYY-MM-DD form. The endpoint returns metrics for that single day only.

```bash
curl -G https://api.anthropic.com/v1/organizations/usage_report/claude_code \
    -H 'anthropic-version: 2026-10-21' \
    -H "Authorization: Bearer $ANTHROPIC_API_KEY" \
    -d 'starting_at=2025-08-08'
```

**2. Read the three top-level fields.** A 200 response holds `data`, `has_more` and `next_page`. The usage records are in the `data` array, and the other two fields control paging.

**3. Check `has_more`.** When it is `true`, `next_page` contains an opaque cursor token such as `"page_MjAyNS0wNS0xNFQwMDowMDowMFo="`. Opaque means that you pass the value back as you received it.

**4. Send the cursor as `page`.** The response field is called `next_page`, but the query parameter is called `page`.

```bash
curl -G https://api.anthropic.com/v1/organizations/usage_report/claude_code \
    -H 'anthropic-version: 2026-10-21' \
    -H "Authorization: Bearer $ANTHROPIC_API_KEY" \
    -d 'starting_at=2025-08-08' \
    --data-urlencode 'page=page_MjAyNS0wNS0xNFQwMDowMDowMFo='
```

**5. Stop at the last page.** There, `has_more` is `false` and `next_page` is `null`. A page holds 20 records by default, and the optional `limit` parameter accepts 1 to 1000.

**6. Expect a different date format in the results.** Each record's `date` comes back as an RFC 3339 timestamp at midnight UTC, for example `"2025-08-08T00:00:00Z"`. That value does not match the YYYY-MM-DD pattern that `starting_at` requires, so cut it to `2025-08-08` before reusing it in a request.